**From written memo to committee slides**

The evening before a committee meeting, Greg learns that the chair wants slides and not the Word memo he prepared with Claude. His usual fix is to paste paragraphs into a blank deck and rebuild the charts himself.

Claude can convert the written memo into a PowerPoint presentation in the same conversation. It restructures the content into slides and creates charts that illustrate the key findings. Greg states the slide count and what each slide covers:

```
Convert this analysis into a 6-slide PowerPoint: title slide with
recommendation, business model overview, competitive comparison with
charts, financial performance trends, valuation summary, and investment
thesis. Visualize trends with graphs and charts.
```

The memo workflow this builds on uses capabilities available to Claude Enterprise customers, and its financial data connectors may require provider subscriptions or licenses.